Corporate representative is one of the witness postures in the `deposition-prep` skill of Anthropic's claude-for-legal litigation-legal plugin, covering depositions under 30(b)(6) or a state equivalent. The skill notes distinct rules for topic designation, for binding the entity, and for the distinction between the witness's personal knowledge and corporate knowledge. Claude is told to research the forum's deposition rule and the 30(b)(6) or state-equivalent procedure, then confirm what topics were designated, who was produced, and the scope of binding testimony.